**Did a telemetry destination start or stop getting a workspace's spans?**

A Claude telemetry destination begins receiving a workspace's spans in two cases: the workspace goes onto an "include" list, or it comes off an "exclude" list while the destination still exists. Spans stop when the workspace goes onto an "exclude" list or comes off an "include" list. In the compliance feed at `GET /v1/compliance/activities`, going onto the list is `platform_telemetry_destination_workspace_added`. Coming off it, by a list edit or because the destination was deleted, is `platform_telemetry_destination_workspace_removed`.